A PHP gym-membership assistant keeps its own transcript and hands each reply from `claude-opus-5-6` back to the SDK as the newest message, whatever the reply contained. One day a class booking goes through from a turn whose output didn't match the schema.

The SDK's tool runner (beta) executes tools when Claude calls them, and it normally skips the calls in a turn that ended with `schema_enforcement_failed`. Models later than Claude 5.5 can return that stop reason in the rare case of a schema mismatch. In PHP and TypeScript there is an exception: if you add the failed turn as the last message with `pushMessages()` or `setMessagesParams()`, the runner runs its tool calls. Read the stop reason before adding anything and leave that turn out. To retry, start a new runner without it.